**Design note: an internal tool for releasing organization Plugins**

The tool lets administrators of a Claude Enterprise organization choose which stored Plugin version members are served. It calls the Update Plugin endpoint of the Claude Plugins API, `POST /v1/organizations/plugins/{plugin_id}`. Each successful call pins the served version with no current way back, so the tool asks for confirmation first.

*Credential.* The tool holds an Admin API key with the `write:plugins` scope, which is what the endpoint accepts.

*Throughput.* Update Plugin has no allowance of its own. It shares 60 requests per minute per organization with all Plugins API requests that create, change or delete something, so the tool sends its writes through one queue.

*Scope.* Choosing a version and changing installation settings are separate actions in the tool. Update Plugin writes no installation settings; those go to `/v1/organizations/plugins/{plugin_id}/installation_settings/{target}`.

*Scan results.* Where the organization has content scanning enabled, the tool reports a 400 with `error_code` `scan_failed` as a version that cannot be served. The endpoint returns it when `content_scan.status` is `errored` or when `content_scan.assessment` is `fail` or `unknown`. Versions assessed as `warn` are accepted, so the tool does not block them.

*Name conflicts.* For a Plugin in the organization's library marketplace, switching to a version other than the served one can fail with 409 and `skill_name_taken`. That happens when the version would add a skill whose name matches an organization skill that the Plugins API does not list. The tool displays `details.skill_name`, which holds the conflicting name.